`https://claude.ai/admin-settings/tunnels` opens **Organization settings > Tunnels**, where setup of a Claude Enterprise MCP tunnel begins. There an Owner (a member with the Owner or Primary Owner role) creates the tunnel and its tokens. Next, the infrastructure team takes those tokens and runs the tunnel stack, a few containers, inside the organization's network. Last, the Owner adds the private Model Context Protocol (MCP) server as a connector under **Organization settings > Connectors**.